The admin who looks after demo scheduling for an inside sales team starts Monday with a mixed list. A prospect needs a meeting, another meeting must move to a different rep, some calendars seem disconnected, and a manager wants numbers.

All of these are scheduling operations that admins can run through Claude with the LeanData MCP, a marketplace plugin connecting Claude to LeanData Orchestration and Scheduling. Its listing names six: check live availability, route and book meetings, reassign meetings, approve credit requests, find broken calendar connections, and pull meeting metrics. Credit requests have a counterpart on the rep side, where a rep can request a credit for a no-show.

Each item becomes a plain request to Claude. For the calendar problem, the listing supplies the wording: "List users with a broken calendar connection."